**A teammate's agent field that is missing from an older install**

Hannah, a platform engineer at a publishing house, is reviewing a pull request that changes how an agent is defined. Her teammate's code refers to a field she has never seen, and she cannot find it in the library copy on her own laptop. Both of them work with Managed Agents through the Anthropic Foundry SDK for TypeScript.

The field is `execution_identity`, and the mismatch comes down to versions. Version 0.6.0 of the Anthropic TypeScript Foundry SDK, released on 2026-10-14, added `execution_identity` to Managed Agents agents. Hannah still has 0.5.0, from 2026-09-28, which predates it.

Upgrading to at least 0.6.0 brings her install in line. That release also added native OpenTelemetry tracing: if the app registers a global tracer provider, the SDK creates spans with it, unless tracing is disabled with `openTelemetry: false` or `ANTHROPIC_OPEN_TELEMETRY=false`.